`BetaBrowserHoldKeyConfig`, `BetaBrowserHoverConfig`, `BetaBrowserJavaScriptExecConfig`, `BetaBrowserKeyConfig` and `BetaBrowserLeftClickConfig` are objects in the Claude API's beta Messages reference. Each one holds the config overrides for a single action of the browser toolset. In the order listed, they belong to `hold_key`, `hover`, `javascript_exec`, `key` and `left_click`. They are among the per-action config objects that the browser toolset defines.